**Q: What's `forgottenRoots` in the result of srt's Windows profile grant?**

It names write roots that the grant dropped. Anthropic Sandbox Runtime (srt) can keep write grants on project roots from earlier sessions. When the profile grant runs, any kept write root that is an exclusion, lies inside one, or lies above one is forgotten, and it is named in the grant's output and in the result as `forgottenRoots`. The reason is that the root's inheriting allow would otherwise reach the excluded store, such as a directory of keys or tokens. A session that asks for such a root is refused anyway.